**Sign in with Google on Vertex AI**

Sign in with Google on Vertex AI was changed in Claude Desktop v5.1231.0 (2026-11-10). After the change, hooks, MCP servers on the computer and commands in the Code tab that call Google Cloud needed the person's own Google Cloud credentials on that computer. One way to obtain them is this command:

```
gcloud auth application-default login
```